Start in the repository root the first time you sync resource files to the Claude API, because the state file is created in whatever directory you run from. That file remembers which resource ID each definition produced, and which organization and workspace the resources belong to. A second run on your laptop or in a CI pipeline reads it to find those resources, so it updates them rather than making new copies. This is why you commit `claude-lock.json`, the lockfile of `ant apply` (`ant` CLI 1.30.0 or later), with your files.